**Worked example: reading the two headline figures for Tines**

Anthropic's case study of Tines, a workflow automation platform for security and IT teams, leads with two multipliers: 10–100x and 100x. They measure different things and belong to different features. Both come from Stephen O'Brien, who leads the Product team at Tines.

**Figure 1: 10–100x is a usability gain.** It applies to complex data transformations. Previously, O'Brien said, a security analyst facing such a transformation had to consult or collaborate with a security engineer. Tines' Automatic Transform Mode, which uses Claude Haiku, lets the user compose the manipulation in natural language without code, so engineering resources are no longer a dependency. The case study says that analysts now complete this work instantly, and O'Brien called the result "a profound usability gain of our product, around 10–100x improvement."

**Figure 2: 100x is a time-to-value gain.** It applies to Agents, Tines' feature for agentic workflows, which uses Claude Sonnet. O'Brien said that Agents can cut workflow-building time "because the AI can do the plumbing on the fly when running." His evidence was one case study in which a workflow of 120 steps was converted to a single-step agent with comparable results. He said that this "corresponds to a 100x time-to-value improvement."

**The background to both figures.** Anthropic's case study says that traditional tools made teams pick between powerful platforms needing engineering expertise and simple tools unable to manage complex, multi-step security operations. It credits Tines with eliminating that choice through no- and low-code simplicity combined with enterprise-grade power, security and flexibility.